**I was under the impression the Port IO plugin for Claude is read-only, basically a search box over the catalog. Right?**

No, it goes beyond searching. The Port IO listing in the Claude marketplace says users can "Execute governed self-service actions and workflows with built-in guardrails." The governance and guardrails are the listing's own description of how those actions run, and its tagline makes the same point with the words "safely run actions." The tool list backs this up: it includes list_actions and a run_action tool, plus upsert tools such as upsert_entity and upsert_blueprint alongside the listing tools.